**Q: I only care about screen share events, but I think a class deriving from `IZoomVideoSDKDelegate` still has to implement the other required callbacks too. Am I right?**

Yes. On Windows, a class deriving from the Zoom Video SDK's `IZoomVideoSDKDelegate` must implement all the required callbacks, but the ones you don't use can be empty. The `ScreenShareManager` example in the partner-built Zoom plugin in Anthropic's knowledge-work-plugins repository leaves these as empty overrides:

```cpp
void onSessionJoin() override {}
void onError(ZoomVideoSDKErrors errorCode) override {}
void onUserJoin(IZoomVideoSDKUserHelper*, IVideoSDKVector<IZoomVideoSDKUser*>*) override {}
void onUserLeave(IZoomVideoSDKUserHelper*, IVideoSDKVector<IZoomVideoSDKUser*>*) override {}
void onUserVideoStatusChanged(IZoomVideoSDKVideoHelper*, IVideoSDKVector<IZoomVideoSDKUser*>*) override {}
void onUserAudioStatusChanged(IZoomVideoSDKAudioHelper*, IVideoSDKVector<IZoomVideoSDKUser*>*) override {}
```

That list is partial. The example omits the rest for brevity and ends with a comment to implement all other required callbacks as empty.